**When a request already hints at the collection mode in TRES Finance**

A phrase such as "just pull balances" points toward one mode of on-chain data collection, yet it is not treated as the final selection. The user is still shown the choice between full data collection, which gathers transactions and balances, and balances only, which skips transactions. Balances only is flagged as the option that fits the request, and the user makes the pick. Claude handles the implied mode this way in the illustrative balance-refresh example of tres-data-collection-commit, the skill in the TRES Finance plugin that triggers data-collection commits.